# Worked Example: From a Hosted MCP Server to a Pre-Allowed Tool

Suppose a Claude Code plugin has a command that must create and search tasks in a hosted service. The Model Context Protocol (MCP) fits the job: according to the plugin-dev toolkit's mcp-integration skill, it exposes external services such as databases, APIs and file systems as structured tools, can provide 10+ related tools from one service, handles OAuth and complex authentication flows, and lets servers be bundled with a plugin for automatic setup.

**Connecting.** For cloud services, the skill says SSE (Server-Sent Events) is best, and it names Asana and GitHub among official hosted servers. Its SSE example needs only a type and a URL:

```json
{
  "hosted-service": {
    "type": "sse",
    "url": "https://mcp.example.com/sse"
  }
}
```

No local installation is required. The OAuth flow runs automatically, the user sees a prompt on first use, and tokens are managed by Claude Code.

**Finding the tool name.** Tools from a plugin's server are prefixed automatically as `mcp__plugin_<plugin-name>_<server-name>__<tool-name>`. The skill's naming example uses plugin `asana` and server `asana`, and gives the full name `mcp__plugin_asana_asana__asana_create_task`.

**Pre-allowing the tools.** The command lists full names in the `allowed-tools` field of its frontmatter:

```markdown
---
allowed-tools: [
  "mcp__plugin_asana_asana__asana_create_task",
  "mcp__plugin_asana_asana__asana_search_tasks"
]
---
```

A wildcard, `"mcp__plugin_asana_asana__*"`, could be written instead. The skill says to use wildcards sparingly, and its best practice is to pre-allow specific tools for security, so this command names its two tools individually.